**Avoiding a double charge after the client redeploys**

A payment tool must not run twice because your client process was redeployed. In Claude Managed Agents with async tools, a restarted client has forgotten which event IDs it handled, and replaying events surfaces answered calls too. Consult your own record before starting any call. If the call is recorded, deliver its result once available; if the work was lost, reply with an error result stating that the outcome is unknown. Don't take pending calls from the latest idle alone, since calls can wait during `running`. The place to find them is the event history.